A dev container that comes with nvm pre-installed can have the Claude Code CLI added on top of the Node.js it already holds. The existing Node.js installation is the one that gets used, so the Claude Code feature can be applied directly. This behavior is documented for claude-code, the devcontainer feature that Anthropic publishes as `ghcr.io/anthropics/devcontainer-features/claude-code:1`.